A cloud administrator at a game studio runs Claude through Claude Platform on AWS. She found a command that removes a finished bulk job using `api.anthropic.com` and an API key, but her team works with AWS credentials and needs the equivalent for that setup.

On Claude Platform on AWS, deleting a Message Batch uses a regional AWS host, a request signed with SigV4 (AWS's request-signing scheme, enabled by curl's `--aws-sigv4` option) and a workspace header:

```bash
curl https://aws-external-anthropic.$AWS_REGION.api.aws/v1/messages/batches/$MESSAGE_BATCH_ID \
    -X DELETE \
    -H 'anthropic-version: 2026-10-21' \
    --aws-sigv4 "aws:amz:$AWS_REGION:aws-external-anthropic" \
    --user "$AWS_ACCESS_KEY_ID:$AWS_SECRET_ACCESS_KEY" \
    -H "x-amz-security-token: $AWS_SESSION_TOKEN" \
    -H "anthropic-workspace-id: $ANTHROPIC_AWS_WORKSPACE_ID"
```

The access key pair goes in `--user`, the session token in `x-amz-security-token`, and the workspace ID in `anthropic-workspace-id`. The batch must have finished processing; she has to cancel an in-progress batch before deleting it.